Local MCP servers, MCP prompts and MCP resources are examples of things a developer may use by running an MCP client of their own alongside Claude. In that setup, data has to pass between MCP types and the types of the Claude API. The SDK supplies helpers that do the conversion, and Claude Platform lists them as client-side MCP helpers.